**I sent my whole history for compaction and the newest messages got summarized too. Shouldn't the Claude API spare those?**

It won't. A request with `"compaction": {"type": "summarize"}` summarizes every message it contains, the newest included. To preserve recent turns verbatim, a beta pattern called keep-tail compaction (header `compact-2026-09-04`), omit them from that request and submit the older turns only.

Suppose a history has two turns and you want to retain the second. The compaction request then carries just the first:

```json
{
  "model": "claude-opus-5-6",
  "max_tokens": 16000,
  "messages": [
    {"role": "user", "content": "Help me name the entities for a recipe app."},
    {"role": "assistant", "content": "Start with Recipe, Ingredient, and Step."}
  ],
  "compaction": { "type": "summarize" }
}
```

Afterward, place the returned summary block ahead of the turn you held back.